**Can I lowercase and trim the first line of an Access Transparency checkpoint before comparing it? Feels more robust.**

No. The comparison is byte for byte. In the transparency log (in beta, read through the Compliance API), a checkpoint is the signed statement committing to every entry so far, and its first line is the origin, the fixed name of your organization's log. Derive the expected value from your organization UUID, for example:

```
axt.anthropic.com/25f6429a-3293-49bf-afed-cb312911554b
```

This is the first check on any checkpoint, ahead of signatures and proofs. If the first line differs from the origin you derived, reject the checkpoint before doing anything else. The origin never changes for the life of the organization.